**`helm uninstall` on a `cma-sandboxes` release**

`helm uninstall`, run by itself on a release of the `cma-sandboxes` chart for Claude Managed Agents on Kubernetes, removes the network policies but not the sandboxes. The sandboxes that the dispatcher made for sessions, and their volumes, sit outside the Helm release. Since the chart's network policies are what confine a running sandbox, those sandboxes keep running with access to the metadata server, the cluster's API endpoint and the private ranges. Stop the dispatcher and delete every sandbox before uninstalling.